An engineering manager, Ruth, has a proposal on her desk to preload a big code base while users type their questions to Claude. Before approving the work she wants to see measured numbers.

The Claude Cookbook's demo of speculative prompt caching, published May 15, 2025, supplied them. The technique warms the prompt cache with a 1-token request during typing. With about 150k tokens of SQLite b-tree source as context, time to first token fell from 20.87 seconds under standard prompt caching to 1.94 seconds with speculative caching, a 90.7% improvement. Total response time dropped from 28.32 seconds to 8.40 seconds, a 70.4% improvement. These figures came from one demo run of each approach, timed from the moment the real request was sent, which in the speculative case was after warming had completed.